# Briefing: Two Invite Types in Anthropic's Beta Organization API

**Context.** Anthropic's beta organization API handles invitations to an organization through its Invites endpoints. There are four of them, all located under `/v1/organizations/invites`: Create Invite, List Invites, Get Invite and Delete Invite. The Invites reference also defines types, and two of them are `BetaOrganizationInviteActor` and `InviteDeleteResponse`.

**`BetaOrganizationInviteActor` is a union.** A union is a type whose value can be any one of several member types. This one has five members. Three of them are `BetaOrganizationInviteUserActor`, `BetaOrganizationInviteServiceAccountActor` and `BetaOrganizationInviteAdminAPIKeyActor`, and the definition adds two more:

```
BetaOrganizationInviteActor =
  BetaOrganizationInviteUserActor
  or BetaOrganizationInviteServiceAccountActor
  or BetaOrganizationInviteAdminAPIKeyActor
  or 2 more
```

**`InviteDeleteResponse` is a single object.** It has three fields:

| Field | Type | Meaning |
|---|---|---|
| `type` | `"invite_deleted"` | Deleted object type, always `"invite_deleted"` for Invites |
| `invite_id` | string | ID of the Invite |
| `id` | string | ID of the Invite, deprecated |

**Deprecation to note.** The `id` field of `InviteDeleteResponse` is deprecated in favor of `invite_id`. The two never disagree, since `id` always holds the same value as `invite_id`, and `invite_id` is the field to use.

**Consequence for code.** A program that reads an `InviteDeleteResponse` can expect one fixed `type` value. A program that reads a `BetaOrganizationInviteActor` value has five possible member types to allow for.